The brand material at Oksana's bakery chain is scattered. The guidelines PDF sits in Downloads, the voice and tone document is attached to an old email, and a developer sent the tokens JSON over chat. She wants Claude to read all three and to save its result somewhere she can find it.

A working folder in Claude Cowork handles both needs. Oksana drags the files, such as `brand-guidelines-2026.pdf`, `voice-and-tone.docx` and `tokens.json`, into one folder on her machine. She then gives Claude access to that folder in the Claude desktop app. When she asks for a brand skill, a reusable command like /on-brand, Claude reads the files from the folder and writes the skill definition back to the same folder.